**I'm new to audit work. What was the problem Armanino was trying to fix with its Claude tool, and how much time did it eat?**

The problem was rejecting incorrect documents. Before Armanino built its Claude-powered request tool, an auditor who received the wrong document from a client had to write a rejection email by hand, and that email often needed review by a senior auditor. Anthropic's case study on the accounting firm puts the effort at 10-15 minutes per rejected item, with 50-75 items typically rejected per audit. Across the thousands of audits Armanino handles each year, this added up to a substantial time sink and a source of frustration, and the process caused stress for auditors and clients alike.